**Q: I'm new to this. What's a minimal Python script that sends Claude a message and prints just the words of the reply?**

With the Anthropic Python SDK, create an `Anthropic` client, which is the synchronous one, and call `client.messages.create`. The client takes your key from the `ANTHROPIC_API_KEY` environment variable.

```python
from anthropic import Anthropic

client = Anthropic()

message = client.messages.create(
    max_tokens=1024,
    messages=[{"role": "user", "content": "Hello, Claude"}],
    model="claude-opus-5-6",
)

for block in message.content:
    if block.type == "text":
        print(block.text)
```

The reply isn't a bare string. `message.content` holds content blocks, each with a `type`. The loop picks out the blocks whose type is `"text"` and prints their `text`.